**Q: Our changelog says a feature is "not enabled by default." That's enough for the Claude Security plugin to consider the feature's code unreachable, right?**

No. The Default Attack Surface Reduction stage of the attack-surface-analysis skill, in Anthropic's Claude Security plugin for Claude Code, tells Claude not to trust changelogs or docs on this question. Claude determines what the default configuration actually enables from the code that sets the defaults. The stage's reasoning is that "not enabled by default" in a changelog is a statement of configuration intent, not of reachability. The phrase records what the developers meant the default to be, and it does not establish whether the feature's code can still be reached.